**Sign-in fails although Anthropic's IP ranges are allowed**

Signing in to Claude Console or claude.ai can fail on a restricted network even after Anthropic's inbound IP addresses have been allowed. Those ranges don't include every host the two products load resources from. During sign-in, for instance, the page pulls in a browser check, and blocking it can break the process. The check comes from hCaptcha, so the network should also permit `hcaptcha.com` and `*.hcaptcha.com`.